**Team memo: rules for connecting MCP servers to our Claude Managed Agents (beta)**

We are adding a project-tracker MCP server to the release-notes agent. These rules apply to it and to every server after it.

**Name the tools you want.** An MCP toolset enables every tool its server exposes unless told otherwise, just as `agent_toolset_20260401` enables all eight built-in tools. Set `default_config.enabled` (java, php: `defaultConfig.enabled`; csharp, go: `DefaultConfig.Enabled`) to `false` and list the needed tools. If the server gains a tool next month, that tool stays off.

**Gate the tools that write.** MCP results are text that people outside our team may have written. Put `always_ask` on an MCP tool that writes when either condition holds:
- We cannot undo its changes.
- Text in a tool result should not be enough to make it run.

**Reconsider the web tools.** Once the agent can change tracker records, `web_fetch` and `web_search` should be off, or limited to sites we operate or trust.

**Remove what is unused.** The old wiki server goes, because the agent no longer calls it.

**Ship the change completely.**
1. Send the full `tools` (csharp, go: `Tools`) array. An agent update replaces it, so an omitted entry is gone.
2. Point each deployment at the new agent version, because deployments pin a version.
3. Update any agent that lists this one in the `predefined_agents` list of its `subagents` or `workflows`. It otherwise keeps its pinned version.
4. Handle open sessions separately, since only new sessions pick up an agent update. Update a session's tools while it is `idle`, again with the whole array.